**Keeping rollback to an older release possible**

Rolling a self-hosted Claude Managed Agents server back to a release from before dynamic workflows (beta) gets costly after a single event: the first background run of an agent-written workflow script. A failed run counts as much as a successful one. From then on, those older releases can't start on the database, so you have to restore a backup taken before that run and give up the changes made since. To prevent that first run, turn off dynamic workflows, which are on by default.